**Troubleshooting: 400 error after adding a `role: "system"` message**

*Symptom.* A Claude Messages API request returns a 400 error after you insert a message with `"role": "system"` into `messages` (a mid-conversation system message).

*Likely cause.* The message carries content and sits in a position that the API does not allow. Content here means `text`, `tool_addition` or `tool_removal` blocks. Every position outside the rule below is rejected with a 400.

*Check what precedes it.* The previous message has to be a `user` turn, or an `assistant` turn that ends in a server tool result. A `user` message holding `tool_result` blocks qualifies.

*Check what follows it.* The system message must be the final entry in `messages`, or an `assistant` turn must come directly after it.

*A placement that fails.* This array splits a tool call from its answer:

```json
[
  { "role": "user", "content": "Run the test suite and fix any failures." },
  { "role": "assistant", "content": [{ "type": "tool_use", "id": "toolu_01", "name": "run_tests", "input": {} }] },
  { "role": "system", "content": "The remaining token budget is now 20,000 tokens." },
  { "role": "user", "content": [{ "type": "tool_result", "tool_use_id": "toolu_01", "content": "12 passed, 0 failed" }] }
]
```

Swap the last two entries so that the notice comes after the tool result and ends the array.

*If an effort change is involved.* In beta, a system message can set `output_config.effort` to change the effort level mid-conversation. With empty `content` and only that setting, it may follow any kind of turn, as long as it goes after everything already sent. It loses that freedom when it is adjacent to a system message with content: the API evaluates consecutive `system` messages as a group, and the stricter content rule then applies to the effort-only message as well.